# Checklist: before connecting the MCP Inspector web client to a remote OAuth server

Work through these items in the server's **Server Settings** dialog.

- [ ] **Era.** Set **Protocol Era** to `legacy`, `auto` or `modern`. **Log Level per Request** applies to modern-era connections and gives the level each outgoing request carries by default; `off` opts out.
- [ ] **Extensions.** Review **Advertised Extensions**, which fills `capabilities.extensions`. A server is entitled to change what it registers according to this declaration, so a missing tool may not be a bug. The fixture `test-servers/configs/advertised-extensions-http.json` drops a tool when you reconnect with the Tasks extension unchecked.
- [ ] **Client identity.** In OAuth Settings, enter the client ID and secret. For a pre-registered client, copy the read-only **Redirect URI** into its registration. That URI is derived from the callback path and the origin where you opened the Inspector.
- [ ] **Scopes and tokens.** Separate **Scopes** with spaces. Decide on **Request refresh token**, **Send scope on token refresh**, **Use DPoP (sender-constrained tokens)** and **Revoke tokens on clear**. Additional authorization parameters and overrides for the authorization and token URLs are available as well.
- [ ] **Headers.** Check what you put here, since the catalog (the server list file) saves headers as written. The secret store receives OAuth client secrets and stdio `env:` values.
- [ ] **Footer.** Read the secret store named at the bottom of the dialog. It shows a warning if secrets are memory-only (lost on restart) or in a file that is unencrypted, loosely permissioned or unreadable. Client Settings and the Add / Edit / Clone server dialogs show the same footer.